Someone has just pressed allow on the permission form of a home weather station dashboard's connector, and the developer is writing the response that hands control back to Claude.

In the beta flow for signing up with Claude, the authorization server first checks the time it stored with Claude's request, the original request for access to the account. Only if that request was saved less than 30 minutes ago does the server redirect to the request's `redirect_uri`, sending its own authorization code and Claude's `state`. Past 30 minutes, Claude refuses the redirect, so the person is asked to connect again from Claude. The status code matters too. Any redirect after the form uses 302 or 303, because a 307 would send the form's contents to the client. Signing in with Claude is a Beta Service whose behavior can change.